If Claude should not look up your other Claude Code sessions or write to them, remove the tools it needs for those two jobs. Consider the cost first: one tool handles both cross-session messages and messages to subagents and agent-team teammates, so blocking it ends those conversations too. That shared tool is `SendMessage`, and the listing tool is `ListAgents`. Both are removed by permission deny rules:

```json
{
  "permissions": {
    "deny": ["SendMessage", "ListAgents"]
  }
}
```